To get a Claude Code custom command called `/frontend:component`, place a file named `component.md` in a `frontend` subfolder, at `.claude/commands/frontend/component.md`. Every slash in the subfolder path turns into a colon in the command, and the file extension is dropped. With no subfolder there is no prefix, which is why `deploy.md` at the top level gives `/deploy`. Both names are derived from the file's position relative to the `.claude/commands/` directory.